One test set contains a change that avoids re-sending the conversation, while a parallel set contains the changes that cannot run with it. Each set is run on every model, effort and thinking configuration carried forward, and the two are never merged. The reason is compatibility: on the Claude API, a message thread, the change that ends the re-sending, rules out some other latency levers. A measured latency search names such parallel sets alternative combinations.